An action-loaded reference is one of two things the QuickDesign skill requires for the closer, the last segment of a multi-segment video. It shows the subject mid-gesture: pointing at something, mid-stride, head turning, or reaching toward an object, and it can be generated with the nano-banana-2 image model if needed. The other requirement is action lines built on motion verbs, such as "She lowers her hand from the wall, takes a small step back, and gives a soft shrug-smile". The skill says the closer should always have a small movement payoff.